**Design note: changing tools in a long-running Claude agent**

*Context.* Our agent runs on Claude Sonnet 5.6 through the Python SDK. It begins in a planning mode, then moves to an acting mode where it gains browser use and a forecast tool.

*Feature choice.* The application decides when the mode flips, which makes this a matter of control. Tool search targets discovery, where Claude picks from a big library unaided, so we use the mid-conversation tool changes beta and announce each switch explicitly. Requests go through `client.beta.messages`, where the SDKs type `tool_addition` and `tool_removal`.

*Rule 1: `tools[]` never changes within a conversation.* An edit there restarts the prompt cache and invalidates prior thinking blocks. Resending them yields a 400 on every account on Claude Sonnet 5.6, as on Claude Opus 5.6, Claude Fable 5.2 and Claude Mythos 5.2, and possibly on other models running the check.

*Rule 2: browser use and computer use are added by reference.* During the `inline-tools-2026-09-15` beta they cannot be defined inline with a `tool_definition`, so they are declared in `tools`. A by-reference addition names an already declared tool, as with our `get_forecast`, declared with `"defer_loading": True` so that it starts hidden:

```python
{"role": "system", "content": [
    {"type": "tool_addition", "tool": {"type": "tool_reference", "name": "get_forecast"}},
]}
```

*Rule 3: wording updates depend on the header.* A deployment sending `inline-tools-2026-09-15` can replace a custom tool's definition by value. Any deployment lacking it has no block that changes a tool under the same name, so tool text stays frozen there and revisions ship with new conversations.